**Copy review: an internal blurb for "Building Effective Human Agent Teams (Beta)"**

A colleague drafted this newsletter blurb for the Claude Academy course:

> "This AI-written course shows you how to put on an AI super suit. You'll learn three principles of human-agent teams: clear roles, a north star, and information access."

The draft has three problems.

**"AI-written" is wrong.** The course was created by a human-agent team, but humans did all of the writing and research for its content. Agents assisted with refining animations and exercise ideas.

**The super suit image is reversed.** The course says that, as agents become more capable, many teams are shifting from single-player AI (asking AI for help with tasks, as an assistant) to multiplayer AI. It describes that shift as much less like "donning an AI super suit" and more like building a human-agent team, something that calls for intention and skill.

**The principles are miscounted and trimmed.** There are four, and the draft leaves out gradual release. Two others lost their qualifiers: the north star is a *written* one, and the access principle is the *right* information access.

Suggested revision:

> "Made by a human-agent team, with humans writing and researching the content and agents helping refine animations and exercise ideas, this beta course treats the move to multiplayer AI as building a human-agent team. You'll learn to apply four principles of healthy human-agent teams: clear roles, a written north star, gradual release, and the right information access."